**Two pieces to write for grouped tool calls**

Giving Claude a way to trigger several tools in one call takes the same two ingredients as any ordinary tool. The developer writes a specification describing the tool and its input, then writes a function that runs when Claude calls it. For an application on Claude with Amazon Bedrock, the only distinctive idea is what the tool does: it invokes other tools. A specification and handler built for that purpose together form the batch tool.